**Writing `BetaManagedAgentsAutoPolicy` in C# and PHP**

`BetaManagedAgentsAutoPolicy` represents the Claude Managed Agents `auto` policy, which lets the server evaluate every tool call. The C# SDK has it from version 12.48.0:

```csharp
PermissionPolicy = new BetaManagedAgentsAutoPolicy()
```

The PHP SDK has it from version 0.48.0:

```php
permissionPolicy: BetaManagedAgentsAutoPolicy::with()
```

If your installed release is older, upgrade it, or build the request with cURL or `ant`.